Two receptionists at a veterinary clinic take turns at one computer under a single operating system login. One uploads a custom set of instructions with a letter template, and the next morning her colleague sees it too, although each signs in to Claude separately.

Claude for M365 is behaving as designed. Skills that a user uploads, including any templates bundled with them, go into the IndexedDB database `claude-local-skills`. Skills that Claude drafted and the user saved locally are stored there as well. This database is scoped to the device profile rather than to the individual user, so anyone who reaches the same store shares its skills. If the receptionists want separate skill lists, each needs her own operating system account.